**Three event types beginning with `span.outcome_evaluation_` turned up in my Claude Managed Agents logs. What order do they come in, and what does each one mark?**

They follow a single grading pass from beginning to end. In Managed Agents (beta), an outcome is a task plus a rubric, and a separate grader scores each iteration of the agent's work against that rubric. For one pass you see:

1. `span.outcome_evaluation_start`: the grader has begun scoring an iteration.
2. `span.outcome_evaluation_ongoing`: a heartbeat sent while the grader is still running.
3. `span.outcome_evaluation_end`: the grader has finished that iteration, and its `result` decides what happens next.

All three carry `outcome_id`. One caveat for log parsers: a `user.interrupt` during an active outcome can produce an end event even though evaluation never started.